**Picking an SDK for a streaming service with refusal fallback. Does the language change retry behavior?**

It does, in two ways, for the Claude SDKs' client-side refusal fallback middleware (beta).

First, consider a refusal that carries no credit token and arrives before any output. Python, Go, and PHP retry it on the next model in your list. TypeScript, C#, Java, and Ruby return it to your code.

Second, the fields of the fallback entry are applied differently. On a streamed retry, Python, Go, and PHP apply all of them. TypeScript, C#, Java, and Ruby apply only `model` and `speed`.

If your entries set anything else, or you want early tokenless refusals retried, the first group covers that. Refusals with a token are retried everywhere, and tokenless refusals partway through the output are returned everywhere.